# Walkthrough: One Run of `/one-pager`

Suppose a banker runs `/one-pager` with a public company's ticker. The command, part of the Investment Banking plugin in Anthropic's anthropics/financial-services repository, directs Claude through five steps to build a strip profile (a one-page company profile).

**1. Gather company information.** The ticker identifies the company, so Claude uses it.

**2. Check for PPT template skills.** Claude runs:

```bash
ls skills/ | grep -E "ppt-template|brand-guidelines"
```

Assume this returns `techcorp-ppt-template`. Claude shows it to the banker and asks whether to use it or a clean professional format. On approval, it loads the skill:

```
skill: "techcorp-ppt-template"
```

Had the search come back empty, Claude would have asked for the path to a branded PowerPoint file, studied that file's structure and layouts to select a fitting one, and fallen back to a clean professional format if no file was offered.

**3. Load the `strip-profile` skill.** Research covers the company overview (HQ, founded, employees, leadership), the business description and positioning, key financials (revenue, EBITDA, margins, growth), valuation metrics (market cap, enterprise value or EV, multiples), and recent developments and news. Top shareholders are researched for public companies, so they are included in this case. Claude then builds the slide.

**4. Visual review.** Claude converts the slide to an image, looks for overlapping or cut-off text, verifies that every data field is filled with no placeholders left, and presents the preview to the banker for approval.

**5. Deliver the output.** The finished materials go to the banker.